Anyone attending a call held by a Model Context Protocol (MCP) group, such as those listed on meet.modelcontextprotocol.io, is in a meeting governed by a project policy on antitrust. It makes no difference whether the host is a working group, which makes binding decisions within its scope, or an interest group, whose decisions are non-binding. In each group meeting, the MCP Antitrust Policy is in force.